Telemetry destinations were added to the Admin API in version 0.134.0 of the Anthropic TypeScript SDK, released on 2026-10-14, and a telemetry destination test endpoint came with them. Two other API additions shipped in 0.134.0: agents in Managed Agents gained `execution_identity`, and spend limit lists gained the `organization_type_not_supported` error.